**The `ending_date` parameter of List User Activity**

`ending_date` closes a date range on the Claude API's List User Activity endpoint, available to Claude Enterprise organizations. It is a UTC date in YYYY-MM-DD format, it is exclusive, and it is valid only together with `starting_date`. The value can be at most today and at most 366 days after `starting_date`. If it is omitted, it defaults to today; that default is resolved once, when the first page is served, and reused for the rest of the pagination sequence.

```http
GET /v1/organizations/analytics/users?starting_date=2026-01-01&ending_date=2026-02-01
```